# Decision guide: picking a Zoom OAuth flow

The zoom-oauth skill, part of the partner-built Zoom plugin for Claude in the GitHub repository anthropics/knowledge-work-plugins, sorts Zoom authentication into four flows. The skill states that it is based on Zoom OAuth API v2 (2024+). The questions below follow its advice.

**Are you automating backend tasks on your own Zoom account?** Use Server-to-Server (S2S) OAuth. One token covers the entire account, so the skill suggests keeping it in Redis, an ephemeral store.

**Are you building a SaaS app that other Zoom users will authorize?** Use User OAuth. Every user has separate tokens, and these belong in a persistent database such as MySQL.

**Does the app run on a device without a browser, such as a TV or kiosk?** Use Device Flow. This flow depends on polling: the device checks back at the interval that `/devicecode` returns, usually 5 seconds. Its code must handle three responses, `authorization_pending`, `slow_down` and `expired_token`.

**Is it a Team Chat bot?** Use the Chatbot flow, which is meant for Team Chat bots only.

**Were you planning to create a JWT app?** That choice is closed. Zoom's JWT App Type was deprecated in June 2023, and the skill reports that no new JWT apps can be created. Existing JWT apps still work but will eventually be sunset. The skill's direction is to migrate to S2S OAuth for server-to-server automation, or to User OAuth.